Before his developers start following and posting in an outside code-hosting project, a procurement lead at a software company records which terms apply to it. One developer has asked to use the GitHub project where news and bug reports about connecting servers to Claude.ai are gathered, so the lead needs the name of the governing document.

The project is anthropics/claude-ai-mcp, the communication hub for Model Context Protocol (MCP) integration in Claude.ai. Its README has a License heading, under which it states that use is subject to Anthropic's Commercial Terms of Service.

The lead therefore lists Anthropic's Commercial Terms of Service as the terms for using the anthropics/claude-ai-mcp repository. The README links to the document at https://www.anthropic.com/legal/commercial-terms, where he can read the terms in full.